**Will starting a hillclimb reorganize the results folder my eval already writes?**

*We've had `eval-out/` for months and other scripts read from it.*

It stays as it is. When a prior eval left a results directory and file layout, `/claude-api hillclimb` (the loop that improves a Claude-powered app against a fixed eval) keeps yours. The `.claude/hillclimb/<flow-name>/` layout is the default only for a fresh start.

What your setup does have to deliver is the per-case data. Each run needs, for every case:

- the full transcript
- `model`
- `usage`
- the grade dict

All four must come from the same model call. Check your runner for that: a transcript from one call paired with `usage` or a grade from another doesn't meet the requirement, whichever layout you use.